Every Friday, Claude posts a recap in a product team's Slack channel, but it only retells the week. Dana, the product manager, wants it to cover decisions, open items and things waiting on people. She has already moved its time once with a single message and expects the content to change the same way.

Claude Tag handles the two cases differently. The recap is a routine, a job Claude runs on a schedule. A message naming the routine can reschedule, pause or stop it, but changing what it does takes two steps. Dana first asks Claude to stop it, as in "disable the Friday rollup". Then, from the channel where the results should post, she sets up the replacement:

```text
@Claude every Friday at 3pm Eastern, post a digest of this week in this channel: what got decided, what's still open, and anything waiting on someone.
```